**Was that slow call attempted more than once?**

Some requests in Rosa's translation pipeline take far longer than others. She suspects that they were retried, and she has been wrapping calls in timers to guess. She wants the actual number.

The Anthropic Python SDK records it. Version 0.33.0 (2024-08-09) added `retries_taken` to the raw response class, so she can log that value from a raw response object:

```python
print(raw_response.retries_taken)
```

A related change affects outgoing requests. In version 0.35.0 (2024-10-04), the client began sending a retry count header, and the same release allowed that header to be overridden. Rosa needs 0.33.0 to read `retries_taken`. If her platform team wants to see or override the retry count header on outgoing traffic, they need 0.35.0.